**Experiment plan: establish a baseline before nudging toward the advisor**

*Question.* An agent uses the advisor tool (beta, header `advisor-tool-2026-03-01`), which lets the executor model ask a higher-intelligence advisor model for guidance. Would a nudge, a user message reminding the executor to call the advisor, help or hurt, and at which turn?

*Why measure first.* Reminders tend to act at once. In Anthropic's tests of a turn-2 nudge, the advisor was called immediately in 74 percent of nudged Sonnet attempts and 98 percent of nudged Claude Haiku 4.5 attempts. A call that early can come before the executor has read the problem or gathered context, and it can displace a better-timed call.

*Procedure.* Run representative tasks with no nudge. In the Python loop, log the first turn whose content includes an advisor call:

```python
if first_advisor_turn is None and any(
    block.type == "server_tool_use" and block.name == "advisor"
    for block in response.content
):
    first_advisor_turn = turn
```

*Reading the results.* If the executor already calls reliably, typically beginning at turn N, set `NUDGE_TURN` (the assistant turn that the reminder precedes) to a value greater than N.

*Published comparison points, both for a nudge at turn 2.*
- Workloads whose first call normally arrived at turn 7 or later: the nudge correlated with task performance dropping 3 to 4 percentage points.
- A browse workload that already called the advisor 86 percent of the time: advisor use went up and task performance was unharmed.

A high baseline call rate therefore did not make the nudge harmful in that test, while a late natural first call went along with a loss.